**What sort of questions is the `color-palette-generator` part of Pagespool's Claude plugin meant for? I'm not a designer, so I wonder whether everyday ones count.**

Everyday questions are what its description lists. The `color-palette-generator` component, included in the Color Palette Generator plugin from Pagespool, is meant for use when someone asks which colors go together or what color something should be. The description's examples include what goes with a green sofa, what goes with navy blue at a wedding, and what color to paint the walls or the front door. The sofa and wedding examples start from a color that you already have, while the wall and door examples ask for a color to be chosen.